**Launch retrospective: four gaps in a quiz app's Bedrock rollout**

The quiz app generates practice questions with Claude Sonnet 5 (`anthropic.claude-sonnet-5`) on Claude in Amazon Bedrock, the `bedrock-mantle` endpoint. These are the gaps found during launch week and what was done about each.

*Token capacity was requested late.* The forecast peak was 3 million input tokens per minute (TPM), above the default quota of 2 million. The team delayed its request because it expected an approval step at Anthropic. No additional Anthropic approval is needed for requests up to 5 million input TPM and 500,000 output TPM, so the 3 million request was within that range.

*Request rate was never planned.* The capacity sheet tracked tokens only. Requests per minute (RPM) is a separate limit that AWS enforces on the Bedrock side, and AWS Support handles adjustments. The sheet now has an RPM row.

*The fallback design assumed a server feature.* The plan relied on the `fallbacks` parameter. Server-side fallback is unavailable on `bedrock-mantle`, so the work was rescheduled around the client-side fallback pattern.

*The evidence for support was thin.* The app discarded the `request-id` of failed API responses, and activity logs were kept for one week. A support case goes to AWS Support or the AWS account team, and it should carry the AWS account ID along with those `request-id` values. The app now records them. Log retention was raised to match Anthropic's recommendation of at least 30 days on a rolling basis. The logs arrive in both CloudWatch and CloudTrail.